**Can I set Claude Code's prompt cache lifetime to something like 30 minutes?**

No, there are only two choices. The environment variable `CLAUDE_CODE_PROMPT_CACHE_TTL` selects the prompt cache TTL (time to live), and Claude Code accepts just `5m` or `1h`. To pick the longer one:

```bash
export CLAUDE_CODE_PROMPT_CACHE_TTL="1h"
claude
```

The choice covers the main conversation, meaning your interactive turns, `-p` turns, and SDK turns, together with the helpers that run inline with them. Weigh the cost before choosing `1h`, because the API bills 1-hour cache writes at a higher rate. You need Claude Code v2.1.242 or later, and `FORCE_PROMPT_CACHING_5M` overrides this variable if it is also set.